**HIPAA readiness and ZDR on the Claude API compared**

Protected health information (PHI) is individually identifiable health information. Organizations that handle it can build HIPAA-ready integrations on the Claude API. Two things must be in place: a signed Business Associate Agreement (BAA) and a HIPAA-enabled organization. With both, supported API features can be used to process PHI in support of the organization's HIPAA compliance.

HIPAA readiness and zero data retention (ZDR) take different approaches. Under the Legacy ZDR arrangement, Anthropic does not store prompts or responses at rest once a response is returned, except where needed to comply with law or combat misuse. HIPAA readiness does not demand immediate deletion. It applies a wider range of privacy and security safeguards, including encryption, access controls and audit logging, which protect PHI throughout its lifecycle. For an organization that handles PHI, HIPAA readiness is the right arrangement, and ZDR is not needed in addition.

Each arrangement covers only eligible features, and the feature eligibility table shows which features fall under which. HIPAA readiness applies to eligible features of the Claude API at `api.anthropic.com`. It also applies to whichever eligible features Claude Platform on AWS and Claude Models on Google Cloud (Anthropic managed) support. Claude in Microsoft Foundry is an eligible service once you satisfy the HIPAA readiness requirements for Microsoft Foundry.

The Claude Console plays a limited part. Eligible organizations can review the BAA, execute it and switch on HIPAA readiness there, but processing PHI through the Console is not covered. Legacy ZDR likewise excludes every kind of Console usage, the playground included.